**How many systems did Claude Cowork draw on when Zapier had it look for engineering bottlenecks?**

Six engineering systems, through 15 SQL queries in one Cowork session. Larisa Cavallaro, an AI Automation Engineer at Zapier, said she connected Claude Cowork to the employee org database, Slack channels, team documentation and Jira, then asked it to identify operational bottlenecks across engineering. By her account, Claude's queries synthesized live data from GitLab, Jira, Productboard, OpsLevel, Jellyfish and incident tracking. All six were centralized in a Databricks warehouse, which at the time of her interview with Anthropic connected 11 source systems across Zapier's entire organization.